A scanner has handed the two-person security team at a game studio a long list of flawed packages. They cannot patch everything this week, and they fear that a rushed update will break the live service.

Anthropic's "Zero Trust for AI Agents" guide addresses both worries under supply chain risk. Its first recommendation is reachability analysis, which means evaluating the reachability of vulnerable code. The aim is to remediate the smallest set that actually matters.

The second recommendation is to combine that analysis with continuous delivery pipelines that run regression tests on updates. The tests let a team deploy patches quickly with confidence that nothing has broken. For the studio, the method is to narrow the list by reachability and then send the remaining fixes through a pipeline that tests each update.